Six graduate students share one lab server, each with a separate login. Jonas has heard that Claude Code sessions can send each other text, and he wonders whether a labmate's session could drop a note into his.

It can't. Cross-session messaging delivers local messages to a session's inbox socket, and Claude Code limits who can use it. On macOS and Linux, the socket is restricted to the operating-system user who owns the session. On native Windows, Claude Code instead requires each connection to authenticate first with a key that only that operating-system user can read. Either way, another user's sessions on a shared machine can't deliver to it, so Jonas has nothing to configure.

The feature is available from Claude Code v2.1.224 on macOS and Linux, including Linux inside WSL 2, and from v2.1.234 on native Windows.